A lawyer at a software company reviews deals in both directions: some where the company buys services and some where it sells its product. Today's agreement is with a firm that could plausibly be either, and she needs to route a problem clause for approval.

Anthropic's escalation-flagger skill, in the commercial-legal plugin of anthropics/claude-for-legal, has Claude settle which side the company is on before matching anything to the escalation matrix, the team's table of who approves what. The rule is usually easy to apply. If the counterparty is a vendor or supplier providing goods or services, the company is purchasing-side. If the counterparty is a customer buying the company's product or service, the company is sales-side. For an unclear case like hers, the skill tells Claude to ask. The answer decides which playbook section the clause is evaluated against.